The `organization_id` query parameter lets one key download plugin archives across several organizations through the Download Plugin Version Archive endpoint of Anthropic's Plugins API for Claude Enterprise. The key must have the `read:org_audit` or `read:compliance_org_data` scope and must have been created for all of a parent organization's linked organizations. Such a key can then read any child organization under that parent that has access to the Plugins API, including plugins in members' personal marketplaces.